**`verify_prompt_for`: the adversarial verifier prompt**

`verify_prompt_for` builds the prompt for each verifier subagent in the Claude API orchestration-mode example (Anthropic Python SDK, `claude-opus-5-6`), where a second wave of subagents checks the first wave's results. The prompt tells the verifier to try to REFUTE the result, to re-derive its claims with the bash tool, and to default to refuted if uncertain. The verdict is delivered through the custom `report_findings` tool, with a citation of the deciding file:line or command output.

```python
def verify_prompt_for(subtask: str, result: str) -> str:
    return (
        "Adversarially verify the subagent result below: try to REFUTE it. Re-derive the "
        "claims yourself with bash rather than trusting the result, and look for evidence "
        "that contradicts them. Default to refuted if uncertain. Call report_findings with "
        "summary 'refuted: <why>' or 'confirmed: <why>', citing the file:line or command "
        "output that decided it.\n\n"
        f"""Subtask: {subtask}

Result to verify:
{result}"""
    )
```